Calls from one Zoom Meeting SDK web mode should not be combined with calls from the other, so a developer first has to establish which mode an app runs in. The identifier in the code shows it: the CDN-delivered global `ZoomMtg` belongs to Web Client View, while the npm-based `ZoomMtgEmbedded` belongs to Web Component View. This rule against mixing APIs is step 1, "Confirm Integration Mode," of the Meeting SDK preflight runbook in the partner-built Zoom plugin of Anthropic's knowledge-work-plugins repository.